**Q: What is TreppMCP? I saw it among the Claude plugins.**

TreppMCP is a connector from Trepp that is listed on the Claude marketplace. Its stated purpose is to bring Trepp's data, analytics and market intelligence directly into AI workflows. The listing names four subject areas: CRE (commercial real estate), CMBS (commercial mortgage-backed securities), CRE CLO (commercial real estate collateralized loan obligations) and Lending. Trepp organizes the connector into three layers, which it calls data, knowledge and analytics, and the marketplace page for TreppMCP has an "Add to Claude" button.